# Two kinds of data in one request: the schema and the messages

A structured outputs request to Claude carries two different things. Message content is the prompt and Claude's response. The JSON schema describes the required shape, either for the response (`output_config.format`) or for a tool's inputs (`strict: true`). The Claude API treats the two separately, and several rules come from that separation.

The API compiles a schema into a grammar and caches it for optimization, for up to 24 hours since its last use. Strict tool use runs through the same grammar pipeline, so its schemas are cached on the same terms.

Message content is not stored that way. Under zero data retention (ZDR), prompts and responses are not retained beyond the API response, unless a model's own data retention requirements apply or retention is needed to comply with law or combat misuse. The ZDR eligibility of structured outputs is listed as qualified, and restrictions apply to Covered Models.

The HIPAA rule follows the same line. Structured outputs are HIPAA eligible, but cached schemas do not receive the protections for protected health information (PHI) that prompts and responses receive. PHI must therefore never be written into a schema definition, which rules out property names, `enum` values, `const` values, and `pattern` regular expressions. It should appear only in message content, where HIPAA safeguards protect it.

Compilation is not part of every operation. Token counting works with structured outputs and counts tokens without compiling the schema. Two other features are compatible as well: batch processing, which runs structured outputs at scale at a 50 percent discount, and streaming, which delivers the output in pieces.